**Q: My ideas usually start out fuzzy, something like "I want my app to do video with Zoom." Am I right that the plan-zoom-product skill has Claude ask me something before it commits to an answer?**

Yes, when the request is ambiguous. The plan-zoom-product skill, found in the partner-built Zoom plugin for Claude in the anthropics/knowledge-work-plugins repository, states the rule as step 3 of its workflow: "If the request is ambiguous, ask one short clarifier before locking the recommendation."

The instruction has two limits. It applies only if the request is ambiguous, and it calls for a single short question. That question comes before Claude locks its recommendation of a Zoom surface, which is the product or interface to build on, such as the Meeting SDK or the Video SDK.